Adding up cost from scored results alone misses part of what an eval of a Claude-powered app consumed. Some attempts finish their model call, incur the charge, and then fail without a scorable outcome, so they are logged as error rows. To get a true total for the run, the spend calculation also counts the `usage` stored on those error rows.